Sofia manages her design team's Slack channel and wants to add a credential whose value stays on the company's own server. What she needs is a secret reference, `secret:<id>` saved on claude.ai, with the value held by Claude Code's self-hosted Agent Proxy.

Her access falls short. Saving a reference takes organization-wide permission to manage Claude Tag, the Slack integration, and permission for one Slack channel doesn't qualify. The **Use secret references from your self-hosted agent proxy** checkbox on the custom connector form has a wider requirement still: among other conditions, it appears only to people with permission to manage the whole organization. She asks such an administrator to save the credential.

She also confirms where her team's sessions run, because a reference works only for sessions that go through a self-hosted Agent Proxy.